For e-discovery and review, Anthropic lists three MCP connectors for Claude. Standing up matters, shaping workspace schema, governing access and analyzing usage in RelativityOne is done through Relativity. Searching, organizing and retrieving project documents by metadata, keyword or document type, with direct review links, is done through Everlaw, a litigation platform. Access to a client's own live matters and to Aurora Legal AI, where each response is limited to what the user is already entitled to see, comes from Consilio.